**Q: A few small Claude Code things I keep wondering about: can I reopen an image I attached, get back older text I cut from the prompt, and search the plugin list?**

Claude Code 2.0.73, released December 19, 2025, added all three.

- **Images:** it added clickable `[Image #N]` links, which open an attached image in the default viewer.
- **Cut text:** it added yank-pop on alt-y. After a ctrl-y yank (a paste), alt-y cycles through the kill ring history, meaning the earlier pieces of cut text. The ctrl-y yank comes first.
- **Plugins:** it added search filtering to the plugin discover screen, where you type to filter by name, description or marketplace.